**AWS IAM (SigV4) for a self-hosted Managed Agents worker**

AWS IAM (SigV4) is one of two ways a self-hosted Claude Managed Agents (beta) worker authenticates on Claude Platform on AWS. The other is an API key generated in the AWS Console. The worker is the process that polls for work and executes tools in your sandbox, and its principal needs the managed policy `AnthropicSelfHostedEnvironmentAccess` attached. An environment key generated in the Console, the usual worker credential, doesn't work against the AWS endpoint.